**Claude finished my anatomy explorer. What can I ask for next? Flashcards, maybe?**

Yes, and more, all within the same conversation. You can ask Claude to add a quiz mode that shows a description or function, has you identify the structure, tracks your accuracy and shows which systems you struggle with. You can request more detail, such as additional body systems or a finer brain view. Claude can also generate companion materials from the explorer's data, including a printable PDF study guide organized by system and Anki-compatible flashcards you can import. Ask it to keep the terminology and clinical correlations consistent with the app, so that the tool and your study materials share one source of truth.